An operations manager with no legal training looks after his company's list of unresolved policy shortfalls. On Monday he asks to see what is overdue. On Tuesday he asks to mark one item as fixed. He wonders why only the second request comes with a question.

The difference is set by the gap-surfacer skill in the regulatory-legal plugin of Anthropic's claude-for-legal repository. A gap is a place where a policy does not meet a regulation. When the Role in the plugin's configuration is Non-lawyer, the skill's compliance-certification gate tells Claude to ask: "Have you reviewed this with an attorney?" It also tells Claude not to mark a gap closed, or produce a compliance certification, past the gate without an explicit yes.

Monday's request needed no such answer because status reports and tracking views do not require the gate. Tuesday's closure does, since closing a gap has legal consequences.